Drift between what the chain shows and what the books record is exposed in TRES Finance by two columns, Check Open (T) and Check Close (T); either one being non-zero signals a mismatch. Following the tres-report-analyzer playbook in the TRES Finance plugin for Claude Code, Claude counts assets drifting at the open against those drifting at the close and lists the biggest amounts. These columns are on the Ledger Reconciliation report's Historical Token Reconciliation tab, and a matching fiat analysis applies to the Historical Fiat Reconciliation tab.